`limits.event_stream_idle_timeout` relates to a behavior that self-hosted Claude Managed Agents introduced after 0.16.0: event streams began closing once 10 minutes pass without an event, with no error sent and the turn possibly still in progress. The lasting fix belongs in the clients, which should reconnect and list past events. Operators upgrading from 0.16.0 or earlier raise this setting for as long as their clients lack that logic.